**Picking the tool requests out of a Claude API response in Python**

*The response content has text mixed in with other stuff. How do I get only the parts where Claude wants something run?*

Filter on each block's `type`. The `message.content` list holds every block that Claude returned, and tool requests are the blocks whose type is `"tool_use"`:

```python
def run_tools(message):
    tool_requests = [
        block for block in message.content if block.type == "tool_use"
    ]
    tool_result_blocks = []

    for tool_request in tool_requests:
        # Process each tool request...
```

The list comprehension skips text blocks and keeps every request, however many there are. In the `for` loop, you run each requested tool and add a tool result block, the structure that carries the output back to Claude, to `tool_result_blocks`.